**How to write the request loop when the advisor tool shares a turn with your own tools**

An agent on the Claude Messages API can give its executor, the faster model doing the task, a stronger advisor model to consult mid-generation. The advisor tool is in beta (header `advisor-tool-2026-03-01`) on the Claude API, Claude Platform on AWS and Claude Models on Google Cloud (Anthropic managed).

**Step 1: declare every tool in one list.** Server-side and client-side tools sit next to the advisor in `tools`. In Python:

```python
tools = [
    {
        "type": "web_search_20250305",
        "name": "web_search",
        "max_uses": 5,
    },
    {
        "type": "advisor_20260301",
        "name": "advisor",
        "model": "claude-opus-5-6",
    },
    {
        "name": "run_bash",
        "description": "Run a bash command",
        "input_schema": {
            "type": "object",
            "properties": {"command": {"type": "string"}},
        },
    },
]
```

A single turn may contain a web search, an advisor call and a `run_bash` request, and the advisor's plan can shape the executor's next choice of tool.

**Step 2: expect unfinished advisor calls.** A response can end with an advisor `server_tool_use` block that has no result yet. The stop reason depends on whether a client tool is also waiting.

| Also in the turn | `stop_reason` | When the advisor runs |
| --- | --- | --- |
| No client `tool_use` block awaiting a result | `"pause_turn"` | When you resume the turn |
| A client call such as `run_bash` | `"tool_use"` | At the start of your next request, after you send the `tool_result` blocks |

**Step 3: handle both branches.** On `"pause_turn"`, resume the turn. On `"tool_use"`, run the bash command and return its `tool_result`; the advice arrives during that next request. A loop that checks only `"pause_turn"` for pending advisor calls overlooks the second case.